**How to turn on the unified Claude beta**

Unified Claude is Anthropic's combined workspace for chat and Cowork, offered as a beta to Team and Enterprise organizations. It is off by default, so an organization gets it only after someone with the right role enables it. These steps cover the process.

1. Check eligibility first. The organization must be on a Team or Enterprise plan. As of the October 8, 2026 announcement, the beta wasn't yet available to organizations that use HIPAA, customer-managed encryption keys (CMEK) or zero data retention (ZDR).

2. Identify who will make the change. The setting is turned on by an Owner or Primary Owner.

3. Open Organization settings > Capabilities.

4. Turn on the setting named "Chat and Cowork unified (beta)". This enables unified Claude for the whole organization.

5. On an Enterprise plan, consider role-level access. Enterprise organizations can also set access for custom roles, and that control is in Organization settings > Roles.

The two settings pages do different jobs. Capabilities holds the organization-wide switch, which applies to both Team and Enterprise plans, while Roles is where Enterprise plans set access for custom roles.

After the beta is on, members can use it on web, desktop and mobile. Their conversations begin as chats, and Claude continues the same conversation in an Anthropic-managed cloud environment when a task needs to run code or work with files.